**New admin here. How do I control whether Claude Code gets skills from MCP servers? A colleague says a `false` in HKCU switches them on.**

The key is `disableDirectMcpSkills`, and your colleague is mistaken: Claude Code ignores a `false` for it in the HKCU registry. To turn these skills on, set `false` in the highest-ranked admin source your organization uses. The admin sources rank in this order: remote settings, then MDM or OS-level policies, then managed settings files.

```json
{
  "disableDirectMcpSkills": false
}
```

In the other direction, a `true` in any admin source turns off skills from MCP servers other than claude.ai connectors, so look through your lower-ranked sources for one. Skills from MCP servers also require Claude Code v2.1.331 or later.